**Conditional Access blocks on Claude for Government sign-in: what to do**

A Microsoft Entra ID Conditional Access policy can block a Claude Desktop user's sign-in to Claude for Government, showing the page "You cannot access this right now". Ask the agency's identity team to find the failed sign-in in the identity provider's sign-in logs. Two fixes are then available: adjust the policy, or have the user sign in from a browser or device that the policy allows. Keep in mind that Claude Desktop opens sign-in in the computer's default browser.